Recruiter BFF, abbreviated RBFF, is a job search plugin for job seekers that appears in the Claude marketplace on claude.com. Its listing describes it as free. The listing also says that the plugin works in plain files owned by the user, summing this up with the phrase "Free, in plain files you own."